A news publisher drafts headlines with Claude Opus 5.6 through Amazon Bedrock (bedrock-runtime). Editors currently copy a declined request into a second tool by hand, and the developer wants that handover to happen automatically.

Client-side fallback does this from inside the SDK. It is middleware that takes a refused Messages API request and sends it to the next model in a list you supply. On Amazon Bedrock (bedrock-runtime), the feature is in beta for these models:

- Claude Fable 5.2, Fable 5.1, and Fable 5
- Claude Mythos 5.2 and Mythos 5.1
- Claude Opus 5.6, Opus 5.5, and Opus 5
- Claude Sonnet 5.6 and Sonnet 5.5
- Claude Haiku 5.5

Claude Opus 5.6 appears there, so the headline tool qualifies. Claude Mythos 5 does not appear, although it is on the separate list for Amazon Bedrock.